**Signing users in without a token tool**

A developer embedding a website in an MCP App may want to avoid sending a sign-in token through a tool, because a client can let the model call that tool and the token can then enter the conversation. Claude passes no session to the site, so some sign-in is still needed for signed-in content. Check whether your sign-in pages can be framed. If they can, show a sign-in form inside the frame in place of the token flow, and no tool handles a token.